`client.messages.count_tokens()` returns a number that is right only for the model named in the call. Claude models don't all split text into tokens the same way, so the same PDF can come to a different number of tokens on a different model. A count made with `model="claude-opus-5-5"` describes the request on Claude Opus 5.5 alone. Count each Claude API request with the model that will answer it.